**Choosing between a firm deadline and a quiet moment**

Ingrid, the IT lead at a newsroom, wants editors moved to a newly installed Claude Desktop version within a working day, but her colleague fears interrupting someone mid-edit. Their third-party (3P) deployment has `disableAutoUpdates` set and `installedUpdateEnforcementEnabled` set to `true`, so the app restarts itself when nobody clicks **Relaunch to update**.

The key `installedUpdateEnforcementHours` decides how long the app waits after it finds the newer version. With a number from 1 to 72, such as 8, the app restarts when those hours end, even while someone is using the computer. With the key unset, the app waits 72 hours and then until the computer has been idle for 10 minutes. Ingrid's deadline needs a number, and her colleague's preference needs the key left unset. Either way, the hours count only while the app is open and the computer is awake.